**What shapes can the `evaluation` object take? I'd like to type it properly.**

On tool-use events in Claude Managed Agents (beta), `evaluation` names the permission policy that produced the outcome, and it has three shapes. `{"type": "always_allow"}` pairs with a top-level `evaluated_permission` of `"allow"`. `{"type": "always_ask"}` pairs with `"ask"`. The `auto` shape nests its own `evaluated_permission` object, as this excerpt of an event shows:

```json
{
  "evaluated_permission": "deny",
  "evaluation": {
    "type": "auto",
    "evaluated_permission": {
      "type": "deny",
      "reason_code": "high_risk"
    }
  }
}
```

For `auto`, the nested `type` repeats the top-level value, so either field gives you the outcome. A `reason_code` is added when the outcome is `ask` or `deny`, so make it optional in your type. Your client should also tolerate a `type` or `reason_code` it doesn't recognize.